# Code review: a draft capture script for Claude Code self-hosted tests

A teammate submitted this Stop hook for testing a Claude Code self-hosted environment (public beta on Team and Enterprise plans). A Stop hook runs when Claude ends a turn and receives the final assistant message on stdin as the JSON field `last_assistant_message`. The aim is to append that message to `$E2E_REPLY_DIR/<session_id>.txt`, so that a test driver on the same host can read it without calling the Anthropic API.

```sh
#!/bin/sh
sid=$CLAUDE_CODE_REMOTE_SESSION_ID
jq -r '.last_assistant_message' >> "$E2E_REPLY_DIR/$sid.txt"
```

**File name mismatch.** The session exports `CLAUDE_CODE_REMOTE_SESSION_ID` with a `cse_` prefix, while the CLI that dispatches the session prints the same ID with a `session_` prefix. The driver would look for a file name that this draft never writes. Rewrite the prefix with `sed`.

**Stray "null".** A final turn with no text, such as one made up only of tool use, carries no `last_assistant_message`. The draft would append the literal string "null". Adding `// empty` turns that case into a zero-byte write.

**Exit status.** The hook must never fail the turn, so every path should exit 0, including the one where `E2E_REPLY_DIR` is unset or missing.

The corrected `e2e-stop-hook-capture.sh`, which requires `jq`:

```sh
#!/bin/sh
[ -n "${E2E_REPLY_DIR:-}" ] && [ -d "$E2E_REPLY_DIR" ] || exit 0
sid=$(printf '%s' "${CLAUDE_CODE_REMOTE_SESSION_ID:-}" | sed 's/^cse_/session_/')
[ -n "$sid" ] || exit 0
jq -r '.last_assistant_message // empty' >> "$E2E_REPLY_DIR/$sid.txt" 2>/dev/null
exit 0
```

**Deployment scope.** Approve this for test runners only. Whenever the directory exists, the hook stores the final reply of every session on disk. A throwaway CI runner can tolerate that, but a production runner image should not include the hook, since someone might set the variable there by accident.